**I prefer typed constants to raw strings. If I upgrade my Claude SDK to get one for Claude Opus 5.6, is there anything else to do?**

Possibly. The constant for Claude Opus 5.6 comes with the latest version of your SDK, so update to that. Then compare version numbers. If the update moves you to a new major version, you also need to migrate to API version `2026-10-21`. That extra step is tied to the major version jump.

The model's ID on the Claude API is `claude-opus-5-6`. Having the constant doesn't finish the migration, because requests that work on your current model can still return a 400 error on Claude Opus 5.6.